**Post-incident review: blank summaries on Microsoft Foundry (hosted on Azure)**

**What happened.** A summarizer for security reports, calling Claude Sonnet 5.6 through the Messages API on Microsoft Foundry (hosted on Azure), saved several blank summaries without logging an error.

**Cause.** The responses were classifier refusals: a safety classifier, which is a check that runs on requests and responses, had declined the requests. A refusal arrives with HTTP status 200, so error handlers and automatic retries did not catch it.

**Mistaken assumption.** The team believed that the short model list for this platform excluded its model. The list is the shortest of any platform, but it has the status Available and names Claude Opus 5.5, Claude Opus 5, Claude Sonnet 5.6, Claude Sonnet 5.5 and Claude Haiku 5.5. The models that it lacks, compared with Microsoft Foundry (hosted on Anthropic), are seven others: Claude Fable 5.2, 5.1 and 5, Claude Mythos 5.2, 5.1 and 5, and Claude Opus 5.6.

**Fix.** Classifier refusals are always on in the Messages API, so the Python worker now inspects the parsed JSON body before it reads any content:

```python
def usable_content(body: dict):
    if body["stop_reason"] == "refusal":
        details = body["stop_details"]
        print("refused:", details["category"])  # can be None
        return None
    return body["content"]
```

**Rejected proposal.** Switching models to make the check unnecessary would not work. Claude Sonnet 5.5 and Claude Haiku 5.5 are listed for Messages API classifier refusals on every platform. Claude Sonnet 5.6 is listed on all of them but Amazon Bedrock, and Amazon Bedrock (bedrock-runtime) does include it.